Claude Mythos 5.2 takes over from Claude Mythos 5.1 through a one-line change in Messages API code, shown here in Python:

```python
model = "claude-mythos-5-1"  # Before
model = "claude-mythos-5-2"  # After
```

Confirm first that your organization has access, since the model is limited to organizations verified through Anthropic's verification programs. After the swap, handle `stop_reason: "refusal"` and check `stop_details.category` before touching the response content. Repeat your effort sweep, measure cost and latency again, and review system prompts, skills and other instructions that were written for earlier models.